**Q: Foundry is Foundry, right? We use on-demand compaction with Opus 4.7 on the Anthropic-hosted option, so it should carry over if we move to Azure hosting.**

Hosting changes the model list. On-demand compaction (the beta in which the `compaction` parameter makes Claude return a conversation summary) is listed for Claude Opus 4.7 on Microsoft Foundry (hosted on Anthropic) but not on Microsoft Foundry (hosted on Azure).

Azure hosting also omits Claude Opus 5.6, Opus 4.6, Sonnet 4.6, and every Claude Fable and Claude Mythos model. Anthropic hosting covers all of those except Claude Mythos Preview, which neither option lists. To keep the feature on Azure hosting, choose among Claude Opus 5.5, Opus 5, Opus 4.8, Sonnet 5.6, Sonnet 5.5, Sonnet 5 and Haiku 5.5.